Invoiced billing is the arrangement in which Anthropic invoices an organization for its API usage. It affects how a Linked billing app (Claude Platform OAuth, beta) gets opened to customers. Normally, Anthropic reviews an app when it is published, but an app owned by an organization with invoiced billing skips that review.